A credential sent in a new request header would appear in full in the log that `--debug` produces in the `ant` CLI, unless the header has been listed as sensitive. Reviewers of anthropics/anthropic-cli therefore check every new credential-carrying header, and the repository's REVIEW.md has them report an unlisted one as Important. The list to update is `sensitiveHeaders`, found in `internal/debugmiddleware`.